A field sales rep hands Claude longer jobs from her work laptop, then looks for the same option on her phone between client visits and can't find it. Her company is on an Enterprise plan.

What she uses on the laptop is Claude Cowork, and its availability depends on the platform. On desktop, Cowork is available on all paid plans: Pro, Max, Ultra, Team, and Enterprise. Web and mobile follow different rules. There, Cowork is available on Pro, Max, Ultra, and Team plans, with Team access in beta, while Enterprise plans get it only when an owner enables it.

For the rep, the next step is to ask an owner of her Enterprise organization to enable Cowork on web and mobile. In the meantime, the desktop version is the one her plan covers.